During a cleanup sprint, a developer on a travel-booking chatbot hears that a certain header for faster Claude responses is no longer needed. He plans to delete it from the shared HTTP client. That client serves three routes: one on Claude Opus 5.5, one on Claude Opus 5, and one on Claude Opus 4.8.

Deleting it everywhere would be a mistake. The header is `fast-mode-2026-02-01`, the beta header for fast mode on the Claude API. On October 15, 2026, fast mode left research preview for Claude Opus 5.5 alone. For Claude Opus 5 and Claude Opus 4.8 it remains in research preview, and fast mode requests to those two models must keep sending the header.

He can drop the header only on the Claude Opus 5.5 route, or leave it on all three, since Claude Opus 5.5 requests that include it keep working.